**Working with one federation issuer by its ID**

Given the ID of an existing federation issuer, the Anthropic TypeScript SDK's beta organization API can read it, change it or archive it, and the result is a `BetaFederationIssuer` in all three cases. Reading is a GET on `/v1/organizations/federation_issuers/{federation_issuer_id}`. Changing uses POST on the identical path, and archiving uses POST with `/archive` appended. The matching methods are `retrieve`, `update` and `archive` under `client.beta.organization.federation.issuers`.

```ts
// client: SDK client; params: request parameters
client.beta.organization.federation.issuers.archive(federationIssuerID, { ...params }); // POST .../archive
client.beta.organization.federation.issuers.update(federationIssuerID, { ...params });  // POST
client.beta.organization.federation.issuers.retrieve(federationIssuerID, { ...params }); // GET
```